An account executive named Tomás wants to group last month's customer calls into themes using Claude Cowork. A colleague told him to install the Sales plugin first, but his company's admin manages plugins and hasn't made that one available yet. He wonders whether he has to wait.

He doesn't. The Sales plugin for Claude Cowork is a bundle of 8 skills for account research, call prep, pipeline review and account health, and it gives the transcript themes workflow a ready-made starting point. Nothing in the workflow depends on it, though. Tomás can skip the plugin, gather his transcripts in a folder, point Cowork at that folder, and ask in his own prompt for themes with counts, quotes and accounts.